# Design note: managing the Code tab in Claude Desktop

**Goal.** A managed Claude Desktop deployment in which the administrator decides where Code sessions run and what the Code tab reaches.

**Where sessions run.** Version 4.23118.0 (2026-11-05) listed four keys in the configuration reference that earlier versions already read. In JSON, `codeSurface` holds the boolean `disableDesktopLocalSessions`, which disables local Code sessions, and the Beta array `sshConfigs`, which defines SSH connections. The `workspace` object holds two booleans: `disableWslSessions` blocks WSL sessions and is read only from an MDM profile, and `claudeCodeProcessWrapperEnabled` selects Claude Code's corporate launcher. Every object in `codeSurface.sshConfigs` can carry an integer `sshPort` and the strings `id`, `name`, `sshHost` and `sshIdentityFile`.

**Code review status.** Turning on `disableNonessentialServices` has a cost for some teams. Version 4.23118.0 made it also stop the Code tab from reading the status of Gerrit changes and GitLab merge requests. Teams on GitHub see no effect from that change.

**Cost in the status line.** The `sessionStatusLine` setting names a program that produces the status line. Version 5.1231.0 (2026-11-10) began passing it `cost.total_cost_usd`, but only while `inferenceModelPricingEnabled` is on. A program that shows cost needs both settings.

**Risk: the first device profile.** The v5.1231.0 notes on `organizationAnnouncement` warned about side effects that come with any device profile. The first one on a computer blocks WSL sessions. If settings were made in Setup, it also takes network access away from Code's shell commands on macOS and Linux, and access stays cut until `coworkEgressAllowedHosts` is set in Setup. The rollout plan should include that Setup change for each such machine.